**Added latency from thinking on easy questions**

An assistant built on Claude Sonnet 5 with an elaborate system prompt may think before replying more often than its developers want. The feature responsible is adaptive thinking, and instructions can influence when it fires. Useful wording makes three points: thinking adds latency, it belongs only where it meaningfully improves answer quality (typically multistep reasoning problems), and a direct response is the choice when in doubt. After adding the instruction, compare performance before and after to see its effect.